**Exam problem: one request, several Opus versions**

*Problem.* A PHP job built on the Anthropic PHP SDK has two request variants. Variant A sends neither a `thinking:` argument nor an effort in `outputConfig:`. Variant B sends `thinking: ['type' => 'disabled']`. Thinking here means extended thinking, Claude's reasoning before its answer.

(a) Compare variant A on Claude Opus 4.7 or 4.8 with variant A on Claude Opus 5.
(b) Name two thinking changes in a move from Opus 5 to Opus 5.5 or Opus 5.6.
(c) A developer adds `thinking: ['type' => 'adaptive']` to variant A on Claude Sonnet 5.6. What is the effect?
(d) How can the job adjust thinking depth on Opus 5.6?

*Solution.*

(a) Opus 4.7 and 4.8 answer with no thinking. Opus 5 thinks by default and does so adaptively, choosing when and how much. The result matches an explicit `['type' => 'adaptive']`.

(b) First, the default effort drops from `high` to `medium`, so variant A runs at a different level. Second, variant B stops working altogether. Opus 5 returns a 400 for disabled thinking only at effort `xhigh` or `max`, whereas Opus 5.5 and 5.6 return it at every effort.

(c) There is none. Sonnet 5.6, like Opus 5.6 and Opus 5.5, always thinks. The adaptive value is permitted and is equivalent to omitting the argument.

(d) It sets the effort in `outputConfig:`, whose default is `medium` on Opus 5.6, Sonnet 5.6 and Opus 5.5. An answer proposing a thinking budget, `['type' => 'enabled', 'budgetTokens' => N]`, earns no credit: all three models respond to it with a 400, as they do to `['type' => 'disabled']`.